In a spreadsheet that already exists, a distinct font color, fill or shading signals the designated input cells. Locating them comes before any change, because they are the only places where Claude should write, and formulas already in the file stay as they are. If the workbook's own conventions conflict with the skill's general guidelines, the workbook wins. Anthropic's xlsx skill in the anthropics/skills repository lays out this approach for editing existing files.